**Finding who sent a request and which session it belongs to**

The last step in verifying an LLM gateway rollout for Claude Code is locating the test message in the gateway's logs. Two questions come up when reading those logs. Which developer sent the request is answered by the credential. Which requests belong to the same Claude Code session is answered by a request header, `x-claude-code-session-id`.